**Writing the on-call note for a failed deploy**

A grant-writing assistant for nonprofits runs on a self-hosted Claude Managed Agents server. One afternoon, a bad deploy takes down the team's assertion callback, the endpoint that the `oauth_exchange` credential supplier calls to start getting a gateway token. Users' messages go unanswered, and the on-call engineer needs to know what broke and what survived.

When the callback or the OAuth token endpoint fails, the current turn ends with a `session.error` event of type `model_request_failed_error`. The session stays usable, so nobody has to create a new one. Once the callback is healthy again, work can continue in the same session.

The reason for the failure is in the server log. Search for a line that contains this text:

```text
credential supplier failed
```

The on-call note can therefore list three steps: search the log, repair the failing endpoint, and keep the sessions.